**The agent ran while I wasn't streaming. Is its output still reachable from the command line?**

Yes, list the session's events. The live stream in the `ant` CLI only carries events emitted after it opens, whereas `ant beta:sessions:events list` is how you read a Managed Agents session's events on request. To pull out just the text:

```sh
ant beta:sessions:events list --session-id "$SID" --transform 'content.0.text' -r --format json
```

Here `$SID` is the session ID. The `--transform` value is a GJSON path: `content.0.text` selects the `text` field of the first item in `content`, so there is no need to pipe through `jq`. List commands in `ant` paginate automatically, and `--max-items N` caps the total number of results if the session is long.